**Avoiding blocked merges when disconnecting GitHub from Claude**

Merges can end up blocked by a required check if a GitHub account is unlinked from a Claude Team or Enterprise organization while Claude Approvals still runs on its repositories. Turning Approvals off on those repositories beforehand avoids the problem. The unlink has other consequences to plan for: Code Review and similar features stop on the repositories, and scheduled tasks run there by a Claude agent identity are switched off. Cloud scheduled tasks belonging to individual members keep running.